**Q: I'm new to running a team with AI agents. Everyone, agents included, just waits for me to hand out tasks. How do I get more initiative?**

Start by asking whether the team has a goal in writing. Claude Academy's course "Building Effective Human-Agent Teams" calls this a north star: a clear goal, written down, that everyone can point to. The course explains that when a clear goal is missing, people cannot be proactive about what's needed next, and agents cannot either. That may explain the waiting you describe. A goal that exists only in your head does not meet the standard, so write it down. The written north star is both one of the course's five readiness checks and one of its four principles of healthy human-agent teams.